**How do I clear `unverified` for a design system plugin?**

*Experienced admin, Claude Desktop on third-party (3P). Our marketplace is served from a web server. The design system doesn't appear, and `main.log` shows the plugin's name with `unverified`. I already set `manifestSha256`.*

You need a different hash. For `unverified`, add the `sha256` of the plugin's archive in marketplace.json. `manifestSha256` goes in the marketplace's entry and is the web server fix for another log word, `unpinned`.

Design systems are the brand and style templates that Claude follows for designs and slides. A web marketplace for them is served from your inference gateway or bootstrap server. In Claude Desktop 6.6395.0 or later you can use another web server, provided that you set both `manifestSha256` and the archive's `sha256`.